To time every action, a developer at a school-timetable vendor overrides `execute` on her Python desktop driver. The driver only takes screenshots and clicks, yet creating it now raises a configuration error.

Her class extends `BetaAbstractComputerToolset20260801`, the beta computer use class in the Claude Python and TypeScript SDKs, used here with `claude-sonnet-5-5`. When a subclass implements `type`, `key`, or `hold_key`, the constructor refuses unless it receives a `confirm` callable or those tools are turned off with `configs`. A class that overrides `execute` counts as implementing all three, which explains her error.

One fix is to pass an approval callable, where `ask_user()` is her own function that asks a person:

```python
desktop = MyDesktop(
    display,
    confirm=lambda context: ask_user(f'Allow the "{context.member}" tool?'),
)
```

The other fix is to disable `type`, `key`, and `hold_key` through `configs`.